**A timestamp that cannot detect change**

A platform engineer is writing a sync tool for Claude spend limits and plans to refresh a stored cap only when its last-modified time moves. Reviewing the scope types, he asks whether that shortcut is safe for all of them.

It is unsafe for `usage_tier`. In the Claude API, this scope is the monthly spend cap that Anthropic sets for a Claude Console organization from its usage tier, or a higher cap that Anthropic granted the organization. It is read-only. Its `created_at` and `updated_at` are the organization's creation time, so `amount` can change while `updated_at` stays the same. For this scope he has to compare `amount` itself.

`usage_tier` is one of seven scope types defined for `scope` and `source` in List Effective Spend Limits (`GET /v1/organizations/spend_limits/effective`), an endpoint supported for Claude Enterprise organizations only, not Claude Console ones.